attribution-budget-decisions, a skill in the Claude marketplace plugin Attribution PPC & Organic - Automations.app, is intended for use when paid and organic investment recommendations are the primary task. It takes observed performance and translates it into a bounded plan. In doing so it keeps observed averages separate from incremental projections. Like the plugin's other skills, it is read-only.